A code-review tool has a "show reasoning" panel fed by a Claude API stream in TypeScript. The request sets `thinking: { type: "adaptive" }` on Claude Opus 5.6, yet the panel stays blank.

The cause is the `display` setting inside the `thinking` parameter, which decides whether thinking text is returned. It defaults to omitted on Claude Fable 5/5.1/5.2, Mythos 5/5.1/5.2, Opus 4.7 and later, and Sonnet 5 and later, so the thinking text comes back empty on those models. Thinking summaries are opt-in, and `display: "summarized"` requests them. They then arrive in `thinking_delta` events.

```typescript
const stream = client.messages.stream({
  model: "claude-opus-5-6",
  max_tokens: 64000,
  thinking: { type: "adaptive", display: "summarized" },
  messages: [{ role: "user", content: "Explain when a recursive function can overflow the stack" }],
});

for await (const event of stream) {
  if (
    event.type === "content_block_delta" &&
    event.delta.type === "thinking_delta"
  ) {
    process.stdout.write(event.delta.thinking);
  }
}
```